Confirming that kept turns are unchanged across a compaction means lining up two requests whose histories begin differently, one with the original messages and one with a summary. A thinking block that was kept, and so appears in both, serves as the alignment point. The check depends on layout: the `compaction` block from Claude API on-demand compaction (beta `compact-2026-09-04`) has to be a standalone `assistant` message, not the opening content block of a kept message. The script that performs this comparison is `prefix_diff.py`.